**Can't I just open a Managed Agents session from Java with a model name and a prompt, and skip the agent object entirely?**

No. A Managed Agents session needs an agent that already exists, which makes creating the agent the required first step. In the Anthropic Java SDK's beta namespace, the order is `client.beta().agents().create(...)` first and `client.beta().sessions().create(...)` second, with the session pointing to the agent, for instance through `.agent(agent.id())`.

The model and system prompt you wanted to send are set on the agent object, along with its tools. Agents are persistent, so this first step happens once during setup. Every later session reuses the stored agent ID.